An events company on Claude Enterprise is removing the project for a conference that has ended. Its owner says that one conversation must stay, because she uses it to plan next year's venue. She had opened that chat from a Cowork session. The developer assumes it is safe since his script deletes only the project.

That assumption does not hold for a project in the new projects experience. If the Compliance API's Delete project call removes a Cowork session from which the project's owner opened a chat, the chat can stop taking messages. It also cannot be counted on to remain after the call, and the delete response will not mention it.

Before deleting, the developer should call List chats with the owner's ID in `user_ids[]` and no `project_ids[]`, then export the venue conversation with Get chat messages.